**Buyer Questions and Answers: monday in the Claude Marketplace**

**What kind of product is monday?**
The Claude Marketplace categorizes monday as an "AI Workspace" and tags it "Powered by Claude". According to its listing, the product is for planning, running and delivering the work of every team, using AI and agents that drive business results.

**Which teams use it?**
The listing says that monday is used across the enterprise by finance, operations, marketing, IT and PMO (project management office) teams.

**Does it include a way to build apps?**
Yes. The app builder is called monday vibe. It takes a user's ideas and turns them into live, working apps that run on the customer's data. The listing's headline for it reads "Build any business app in minutes", which is the listing's own claim about scope and speed.

**How is monday purchased?**
monday is available through the Claude Marketplace. Its page carries a "Request to buy" option and invites organizations to contact the team to find the right path for them.

**Can an existing Anthropic commitment be used?**
An organization that already has an Anthropic commitment can apply it to monday through the Claude Marketplace. The listing's wording is conditional: "If you have an existing Anthropic commitment, you can apply it here."

**Does the listing state a price?**
The listing shows no price. It directs buyers to request a purchase or to contact the team.